The board of a regional library network has approved a new look, and Kwame, who maintains the design of its patron app, is counting screens. If he has to change the buttons and colors one screen at a time, he expects to miss some.

In Subframe, the UI design plugin for Claude, the design system acts as a single source of truth. The design system consists of components and of design tokens, the style values kept in a theme. Two things follow, according to the marketplace listing. New screens are designed with those same components and tokens, and every screen updates when the components or tokens change. For screens designed in Subframe on that system, Kwame would change the button component or the token itself, and the screens would update to match.